Amara trains new agents at a travel company's call center and has a long style guide, full of markdown headings and bullet lists. She wants to use it as the grading standard for an automated agent that drafts itinerary replies, and she asks whether she must convert it to some special format and how long it may be.

No conversion is needed. In the `anthropic_beta_deployment` resource of the Anthropic Terraform provider, `initial_events.user_define_outcome.rubric.text.content` holds the rubric, meaning the instructions for grading the outcome. It can be plain text or markdown, and the grader treats either one as freeform text. The limit is 262144 characters.

```terraform
rubric = {
  text = {
    content = "## Tone\n- Friendly greeting\n- Dates written in full"
  }
}
```

If Amara's guide fits within 262144 characters, she can paste it in as it is.